# Two prompt-length thresholds that shape a Claude Haiku 5.5 bill

Prompt length matters at both extremes. Below one line, a prompt cannot be cached; above another, it pays more per token.

## The lower threshold: minimum cacheable length

Prompt caching applies only to prompts that reach the model's minimum cacheable length. That minimum is 512 tokens for Claude Haiku 5.5 and 4,096 tokens for Claude Haiku 4.5. In Anthropic's run of 79 scripted tasks on Claude Managed Agents, four of every five Claude Haiku 4.5 requests (80%) were not cached, and each of them had a prompt of about 4,100 tokens or fewer.

## The upper threshold: long context pricing

A Claude Haiku 5.5 request whose prompt exceeds 100,000 tokens pays higher long context prices, and each request is priced by its own prompt length. In the October 7, 2026 run, only 87 requests, about 5%, crossed that line, yet they accounted for 73% of the model's cost. Viewed by task, eight long-context tasks made up three quarters of the total.

This concentration explains a gap. Per-token prices fell by up to 90% from Claude Haiku 4.5 to Claude Haiku 5.5, while the token cost of the task set fell about 75%, at list prices with 5-minute caching and without session runtime.

## Between the thresholds: session length

Clearing the minimum makes caching possible, but the savings depend on how often cached tokens are reread. These sessions had a median of 4 requests. Most input arrived as tool results on the second or third request and was read back from the cache only once or twice, so pricing all input uncached came to just 1.7 times the cached cost for Claude Haiku 5.5. On the counts as recorded the ratio was 1.9, because each task's five attempts ran side by side and read one another's cache entries.